No Anthropic SDK in the project means that nothing from the SDK sends trace headers, so the TypeScript code that builds the Claude API request has to add the trace context itself. While your OpenTelemetry span is active, copy its context into the headers and then send the request. The API spans are then connected to your trace. Using `@opentelemetry/core` and `@opentelemetry/api`, the copy is done by `W3CTraceContextPropagator`:

```typescript
const propagator = new W3CTraceContextPropagator();
propagator.inject(context.active(), headers, defaultTextMapSetter);
// Send the HTTP request with these headers.
```